Claude Models on Google Cloud (Anthropic managed) changes which worker to use for self-hosted Claude Managed Agents sandboxes (beta). Users of this offering should implement their own worker instead of running the `ant` CLI worker or a Python, TypeScript, or Go SDK worker. Implementing your own worker means calling the Environments Work endpoints directly.